**JSON, prose or a limit notice: identifying how a worker ended**

The shape of a worker's output in Anthropic's Python orchestration mode example (Claude API) reveals which exit it took. Indented JSON containing `summary` and `findings` means the worker called its `report_findings` tool. Ordinary prose means the response stopped for some reason other than `tool_use` or `pause_turn`, and its text blocks were concatenated. The line "(subagent hit the turn limit before finishing)" means the loop ran through its allowance of turns, `MAX_SUBAGENT_TURNS`, without reaching either of the other endings. All three exits are in `run_subagent`.